**Collecting a line of text from the user in a Claude Code mod**

When a Claude Code mod needs the user to type something short, such as a title, and confirm it with Enter, the element to draw is `Input`. Pressing Enter calls whichever function the mod passes as `onSubmit`, and the field is a single line unless configured otherwise. The mod gets the element from `$.ui.resolve(e)` inside its `ui.render` hook:

```javascript
const { Input } = $.ui.resolve(e)
return Input({
  key: 'title',
  label: 'Title',
  placeholder: 'Type a title and press Enter',
  value: '',
  submitLabel: 'save',
  onSubmit: noop,
})
```

Replace `noop`, a do-nothing placeholder function, with the callback that handles the submission.